Project metadata arrives oldest first, ordered by `created_at`, when it is listed through Anthropic's Compliance API, and the listing supports filtering. That operation is "List projects". Details for a specific project come from "Get project details", and removal for compliance purposes is handled by "Delete project". Those last two share one path and differ only in HTTP method:

```http
GET /v1/compliance/apps/projects
GET /v1/compliance/apps/projects/{project_id}
DELETE /v1/compliance/apps/projects/{project_id}
```